**Filling in the blanks before running the cleanup prompt**

A contractor named Tomás has inherited a finished language port and is about to paste in a prompt that clears its deferred work. He sees bracketed words in the text and wonders what to put there.

The prompt is the post-parity burndown, `prompts/06-post-parity.md`, in Anthropic's Claude Code Migration Kit. It has two placeholders:

- `[target tree]` is the code from which Claude collects the `BUG(port)`, `TODO(port)` and `PERF(port)` markers.
- `[reviewer model]` is the model that the reviewers of each fix run on.

Tomás does not choose the second value himself on the day. The reviewer model comes from the Model plan that was signed off at the feasibility gate. He looks up that plan, copies the model it names into `[reviewer model]`, and fills in `[target tree]` before running the prompt.